The clarity-accessibility skill is part of Automations.app's Microsoft Clarity Skills plugin in the Claude marketplace. It turns behavior signals into accessibility review hypotheses. While doing so, it distinguishes analytics clues from direct accessibility testing, so the clues drawn from behavior data are kept apart from results that come from testing accessibility directly.